`computer_20251124` is the earlier computer use tool on Claude Platform. A request to Claude Fable 5.2 (`claude-fable-5-2`) that includes it returns a 400 on every platform except Amazon Bedrock. The replacement is `computer_toolset_20260801`. This is one of the four breaking changes between Claude Fable 5.1 and Claude Fable 5.2, so computer use code needs its tool definition reviewed during migration.